**Q: Gambit Robotics' device only watches the stove, right? I assume it's no help while I'm still chopping.**

It covers prep too. According to Anthropic's case study on Gambit Robotics, users can show their prep work to the kitchen device, with chopped vegetables given as the example, and Claude evaluates whether they are ready for the next step. Prep is also part of how the device organizes a recipe, since Claude separates prep steps from cooking steps when it structures one. The guidance changes with use as well: over time, the system personalizes recipes to how a particular user actually cooks.